Code Review, the Team and Enterprise feature in which Claude reviews GitHub pull requests, posts its findings as inline comments along with a check run. By itself, a review neither approves the pull request nor blocks it. An organization that wants the review's result to determine who has to approve the pull request sets that up in a Claude Approvals policy file.